**Q: Can I stop people from using bypass permissions mode in Code sessions on Claude Desktop on 3P?**

Yes. The configuration key `disableBypassPermissionsMode` removes bypass permissions mode from Code sessions in Claude Desktop on third-party (3P), where Code is the embedded Claude Code interface. Set the key where your devices get their configuration.

That is one of two permission-mode controls available to an administrator during setup. The other is configuring Auto mode. After you deploy your limits, check that your policy applies by starting a new Code session on a test device that runs Claude Desktop 5.1231.0 or later.